A second question about enterprise data often builds on the first one, so it has to be asked in the context already established with Genie. The means of doing this is a conversation id, passed when the follow-up is asked. That mechanism is part of the Databricks Genie connector, the Claude marketplace listing that exposes Databricks Genie as an agentic analytics tool over MCP.